A research operations manager at a materials lab keeps a spreadsheet of how long each vendor holds on to what her chemists send. For the Claude Science desktop app she had typed a single number into a single cell, and a colleague doubted that it fit every case.

The row needs splitting. Requests that the app sends to models Anthropic designates as Covered Models are retained for 30 days, and the purpose is to support Anthropic's safety work. Feedback submissions, which a member chooses to send, are kept under separate feedback terms, so the 30-day figure shouldn't be copied into that line. Anthropic's support article "Data retention practices for Covered Models" describes the 30-day practice.

Her sheet should also note that the desktop app has closed: access ended on December 16, 2026, or January 8, 2027 for Enterprise.